Woodworkers enter their board sizes into a cut-list planner, which lets Claude reason for a set number of tokens before proposing cuts. On Claude Haiku 4.5 the request sent `thinking: {"type": "enabled", "budget_tokens": N}`. Claude Haiku 5.5 returns a 400 error for that value.

The newer model uses adaptive thinking, in which an effort setting rather than a token budget controls how much the model thinks. The developer either omits `thinking` or sends `{"type": "adaptive"}`, and sets the level in `output_config.effort`:

```json
{
  "model": "claude-haiku-5-5",
  "max_tokens": 16000,
  "thinking": { "type": "adaptive" },
  "output_config": { "effort": "medium" },
  "messages": [{ "role": "user", "content": "Plan cuts for six shelves from two boards." }]
}
```

Thinking counts toward `max_tokens` on Claude Haiku 5.5, so the planner's Messages API limit must leave room for both the reasoning and the cut list.